A supermarket chain already runs a dedicated assistant for its pharmacy. The platform owner building the new shopping assistant must decide what happens when a shopper raises a pharmacy task.

Anthropic's guide to commerce agents (September 2, 2026) addresses domains that already have a purpose-built agent. If a pharmacy or financial-services experience runs a dedicated agent with its own compliance surface, the right move can be a hand-off. That agent takes over the task and works with the user directly through its own loop until the task is done.

The guide separates this from delegation by ownership of the conversation. A hand-off makes the domain agent the user's counterpart. Delegation keeps the orchestrator, the main coordinating agent, in charge, bouncing the domain agent in and out within a single turn and degrading on every exchange.